The author of a chat application that connects to many Model Context Protocol (MCP) servers wants the app itself to check on slow jobs, without involving the agent. She tries writing generic code that detects "start", "status" and "result" tools, and it breaks on each new server.

SEP-1686, the tasks proposal created on 2025-10-20, explained why a host application cannot take ownership of this orchestration. Tool-splitting is based on convention and is implemented differently across servers: one may use three tools for a single conceptual operation, while another uses more for a complex, multi-step operation. The proposal introduced the task primitive and a task ID for querying state and results, for servers that support it. Tasks shipped experimentally in the `2025-11-25` specification, and the draft specification moves them into the `io.modelcontextprotocol/tasks` extension, so she should check the current specification.